The Virtual Claude Code Workshop, presented by Anthropic with Tenex, is described as a 1.5 hour product experience. Its intended audience is engineers who ship in codebases they did not write. That group includes platform, product and infrastructure engineers, along with the teams that own what runs in production.